**Comma-separated or repeated `anthropic-beta` headers**

`anthropic-beta` can name several beta (experimental) features in one Claude API request, in either of two forms. The comma-separated form uses a single header:

```http
anthropic-beta: feature1,feature2,feature3
```

The repeated form uses one header per name:

```http
anthropic-beta: feature1
anthropic-beta: feature2
anthropic-beta: feature3
```

The Claude API reads every `anthropic-beta` header in a request, which makes the two forms equivalent there. Claude Models on Google Cloud (Google managed) reads only one such header, so the repeated form does not work on that platform.